Building a frontend for a shopping or merchant agent means rendering its stream of events. One card is needed per component in the role's `PRESENTATION_COMPONENTS` (`enrichment.py`), and its props are the payload model from `tools/presentation.py`; output of `present_suggestions` appears as composer chips. Teams with no frontend can run `npm ci` in `examples/` and begin from the `examples/retail/` web apps, built over `examples/web-shared/`. In that shared directory of `anthropics/commerce-agents`, `turn.ts` demonstrates swapping a `ui_partial` for its `ui`, and `protocol.ts` mirrors the events listed in `commerce_common/streaming.py`.